The new review screen for a hotel concierge bot shipped on Friday, and so far it has a zero percent success rate: each flagged message that it requests returns 404. The developer has already confirmed that the credential is the right kind.

When every Safety Cases API message read (a request to read a flagged message) returns 404, begin by checking the requests against the limits on message reads, and try again later. If the errors continue, contact your Anthropic account team, because two possible causes concern the organization as a whole. One is that Anthropic hasn't turned on message reads for the organization. The other is that the organization no longer has Anthropic's approval to turn off Anthropic Human Review. In his note to the account team, the developer asks about both possibilities by name.